Marta, an executive assistant, looks up meeting rooms many times a day by chatting with Claude, which uses her company's room booking MCP server. Claude stops to ask her permission before every search, and she is tired of approving simple lookups. She still wants the final say before anything is actually reserved.

The prompts come from Manual mode. In chat, when Claude is in Manual mode, it asks the person to confirm before it uses a tool. Marta doesn't have to approve every tool each time, however. She can choose to always allow a tool that only reads data, here `find_available_rooms`, so searches no longer need her confirmation. She leaves `book_room`, the tool that adds a booking, as it is and goes on confirming each booking. This works because the server offers searching and booking as two separate tools.